**Support reply: "Can you remove our EFS bucket from your setup?"**

*Ticket.* A customer holds their own bucket and their own key under Enterprise Frontier Safeguards (EFS). They are tidying their cloud account and ask the platform's support team to delete the bucket's storage destination so that they can retire the bucket.

*Reply from the platform.*

Hello,

We can't delete the storage destination. Your traffic reaches Claude through a workspace that we linked to your organization alone, with your bucket and your key attached to it. That workspace has already used the bucket, and under EFS a platform can't delete a storage destination after that point.

Please take the bucket off your cleanup list, and plan to keep three things in place:

1. The bucket itself.
2. The key that you attached.
3. Anthropic's access to both the bucket and the key.

You also asked who controls revocation. In EFS, whoever holds a key can revoke it for the traffic that uses it. You hold this key, so that ability is yours, and it applies to the traffic that uses your key.

Regards,
Platform support

*Internal note for support staff.* Raise the deletion limit with a customer before the linked workspace first uses their bucket, because that first use is what triggers it. For a customer who brought a bucket but no key of their own, adjust the reply: the items to keep are the bucket and Anthropic's access to it.